**`api.anthropic.com` in `allowed_hosts`**

`api.anthropic.com` is the host that sandbox code must reach to call the Claude API directly, and in a `limited` Claude Managed Agents (beta) environment such calls work only if `allowed_hosts` lets the sandbox reach it. This matters when an agent holds a Claude API key or access token, which it should not, even in a vault. Code could do anything that credential allows, such as starting or deleting sessions or using web search and web fetch. The agent's tool settings, approvals and budget do not apply to those calls.